A sale post scheduled for after the sale has ended is one of three scheduling mistakes Claude is told to point out before showing a content calendar. The other two are a promotional post that falls on a holiday and a pair of posts about one product on one day. Flagging these conflicts ahead of presentation is an instruction in the social-content-engine skill of Anthropic's Small Business plugin.